When a stopped machine carries a safety implication, the reader should see that flag ahead of any suggested cause. No diagnosis suggestion is allowed to come earlier, whatever the normal sequence of reading evidence and ranking causes would imply. Anthropic's Claude for Manufacturing plugin sets this rule for Claude in the `breakdown-to-next-report` skill, whose quick start puts it as "SAFETY FIRST. Any safety implication surfaces before any diagnosis. Always".